Risk management sits in the middle office in Anthropic's guide "The AI investment firm", which splits each function of a firm into work for Claude and work for people. At this seat the guide has Claude take on daily commentary, breach notes and scenarios. Deciding which risks matter and when to escalate stays with the risk team.